**Block, Skip, Report or Fall Back: Four Responses in root-cause-capa Compared**

The `root-cause-capa` skill in the Claude for Manufacturing plugin investigates an NCR (nonconformance report) and drafts the 8D, an eight-discipline corrective action report. It does not respond to every gap in the same way. The four cases below differ in how much of the work is affected.

| Gap | Response | What the skill instructs Claude to do |
|---|---|---|
| The NCR's cited requirement is missing | Block | Point back to the `ncr-writeup` skill |
| The finding is subjective, with no measured characteristic | Skip one check | Omit the SPC (statistical process control) check and say why |
| The quality document library is unavailable | Report | Run no recurrence check and report `no_searchable_history` |
| The `Artifact` or `ArtifactData` tools are unavailable | Fall back | Offer the Quality page in the conversation |

Only the first of these four cases is a block. In the second, a single check is dropped because it has nothing to measure, and Claude is told not to put an impression in its place.

The third case concerns how a blank result is interpreted. In the skill's words, "Absence of recurrence is not evidence of a one-off." When no prior history exists, Claude is to say so, and `no_searchable_history` is never read as meaning that this is a first occurrence.

The last case leaves the analysis alone, since both the investigation and the 8D are unaffected. The change is in delivery: the page offered in the conversation shows the current NCR only and carries the message "The Quality Register was not updated".